An intern is troubleshooting a failing automated job and has two ideas: grant the job broad access so nothing is refused, and dump its settings into the log to see what it received. The CLAUDE.md file of the anthropics/claude-agent-sdk-python repository, which holds the Claude Agent SDK for Python, speaks against both in its guidance on security hardening for GitHub Actions.

Its rule reads: "Keep each workflow's `permissions:` block minimal, and never print tokens or environment variables in workflow logs." The `permissions:` block is where a workflow's permissions are set, and the rule applies to each workflow. The logging rule covers both tokens and environment variables, and it says "never," with no exception stated for debugging. The intern leaves the `permissions:` block minimal and investigates the failure without writing tokens or environment variables to the log.